**Throttled while under the plugin request limits**

A publishing pipeline in a Claude Enterprise organization can stay below 60 writes per minute and still have an upload turned away. The organization may have gone over its content-scan rate, or the service may briefly lack capacity. A capacity shortage can also affect served-version changes and validations. The pipeline needs no separate branch for each cause, since pausing for the time in `retry-after` and sending again is right for all of them. The Plugins API reports each case with status `429`.